A new hire inherits the storage directory for a Claude-based translation service, with no record of which ids the first run used. Her apply fails with an error about a kept value.

That error from the Enterprise Frontier Safeguards (EFS) Amazon S3 Terraform setup on Claude Platform prints what she needs. The kept value has the form `anthropic-efs:<organization_id>` or `anthropic-efs:<organization_id>:<user_profile_id>`: the organization id follows the first colon, and any user profile ID follows the second. If the value is right, she reruns with those ids, omitting `user_profile_id` when there is no second colon.

Changing the ids on purpose takes the new values with `-var` plus a replace flag:

```bash
AWS_REGION=us-east-1 terraform apply -var "bucket_name=<bucket name>" \
  -var "organization_id=<organization id>" -var "region=us-east-1" \
  -var "user_profile_id=<user profile ID>" \
  "-replace=terraform_data.first_external_id"
```

Forcing the change replaces the IAM roles, and once "Test setup" has passed, Anthropic can then no longer reach the bucket.